Multiplayer AI changes what AI agents are able to do for a team. In this mode, described in Claude Academy's course "Building effective human-agent teams," agents and humans work together in a shared space with shared context. The course lists two results as a key takeaway: agents can be more proactive, and they can be more personalized. Single-player AI, where each person uses AI alone, tends instead to leave information siloed away from the team.